# Bug report: a hand-written stream assembler loses Claude's reasoning

**Component:** a Python function that turns Claude API stream events, parsed as dictionaries, into the assistant message for a tool loop.

```python
blocks = {}
for event in events:
    if event["type"] == "content_block_start":
        block = event["content_block"]
        if block["type"] in ("thinking", "text", "tool_use"):
            blocks[event["index"]] = block
    elif event["type"] == "content_block_delta":
        delta = event["delta"]
        if delta["type"] == "thinking_delta":
            blocks[event["index"]]["thinking"] += delta["thinking"]
        # text and tool input handling not shown
```

**Defect 1: signatures stay blank.** A streamed thinking block begins with `thinking` and `signature` both set to `""`. Its `thinking_delta` events follow, then one `signature_delta`, then `content_block_stop`. The function never handles `signature_delta`, so each block keeps the empty placeholder instead of the encrypted reasoning.

**Defect 2: redacted blocks disappear.** If part of the reasoning is redacted for safety, the API may send a `redacted_thinking` block: encrypted data, no text. It arrives complete in `content_block_start`, possibly followed by an estimated token count. The type list above excludes it, nothing warns about the loss, and the turn breaks. It is a different thing from the empty `thinking` block seen with `display: "omitted"`, and it has to be returned like any other thinking block.

**Why it matters:** a request that returns tool results is required to carry all thinking blocks from the turn in progress.

**Fix:** delete the function and get the final message from the Python SDK's final-message helper, which keeps each block's signature. Then append its `content`, untouched, as one assistant message:

```python
messages.append({"role": "assistant", "content": final_message.content})
```